ApolloDocsRead, or Docs Read, belongs to Apollo GraphOS Tools, a hosted MCP server that connects AI coding agents to Apollo's official documentation. The tool retrieves the full Markdown content of any Apollo documentation page. According to the plugin's Claude marketplace listing, the purpose is to let agents provide guidance that is complete and detailed.